# Questions and answers: remote and stdio MCP servers that stop mid-session in Claude Code

**Does Claude Code bring back an MCP server that stops while I'm working?**
That depends on the type of server. A remote server that drops is reconnected automatically. A stdio server that exits in an interactive session is not.

**How many times does it try with a remote server?**
Up to five times at first. During those attempts, the `/mcp` panel of an interactive session lists the server as pending. After the fifth failure the state becomes failed, unless the server must be authorized again, in which case it is marked as needing authentication. You can reconnect a failed server from `/mcp`.

**The failed server is labeled `retrying`. Should I do anything?**
You can simply wait. In that state Claude Code can keep making attempts for as long as about a day.

**How do I make those retries stop?**
Disable the server for the project in `/mcp`. Claude Code keeps the server's configuration and lists it as disabled.

**My stdio server exited in an interactive session. What now?**
Claude Code marks it as failed, just as it does when a stdio server fails its first connection in an interactive session. Open the server's menu in `/mcp` and choose **Reconnect** to start it.

**Is a stdio exit handled the same way without an interactive session?**
No. In a `claude -p` run or an Agent SDK session, a stdio server that exited mid-session is started again by Claude Code as soon as Claude next calls one of that server's tools.